**Three questions, in order, before limiting Claude's web tools**

Domain lists for `web_search` and `web_fetch` are easiest to plan by settling the platform, then the API, then the list contents.

**1. Where does Claude run?**

| Platform | Messages API | Managed Agents |
| --- | --- | --- |
| Claude API | Available | Beta |
| Claude Platform on AWS | Available | Beta |
| Claude Models on Google Cloud (Anthropic managed) | Available | Beta |
| Claude Models on Google Cloud (Google managed) | Available | Not listed |
| Microsoft Foundry | Available | Not listed |

The two Google Cloud rows differ. The Anthropic managed row copies the Claude API and AWS rows, whereas the Google managed row copies Microsoft Foundry.

**2. Which API does the row allow?**

The Messages API column is the only one filled on all five platforms. Claude Managed Agents is an option on the top three, for all models. On the bottom two, the Messages API is the sole listed choice, and the list is set on the tool in the request.

**3. If the answer is Managed Agents, does the setup fit?**

Send the `managed-agents-2026-04-01` beta header. On the agent toolset's `web_search` and `web_fetch` entries, set `allowed_domains` (the only reachable hosts) or `blocked_domains` (hosts that are never reachable). Keep each list within 64 domains, all written in ASCII.

Check the `web_fetch` list for paths as well. Managed Agents does not let a `web_fetch` domain include one, which is a departure from how the Messages API handles domain lists. A gardening assistant that wants `web_fetch` to read `example.org/seeds` would list `example.org` on the toolset entry.